**Customer-managed encryption keys on the Claude Platform**

Anthropic's Claude changelog announced that customer-managed encryption keys, abbreviated CMEK, became generally available on the Claude Platform. The feature lets eligible Claude Platform organizations encrypt certain stored data with a key that they control. Two qualifiers in that description matter: the feature is for eligible organizations, and it applies to certain stored data.

The key lives in the customer's cloud key management service, or KMS. Two such services are supported: AWS KMS and Google Cloud KMS. An organization owns a key in one of them, and certain data at rest on the Claude Platform is encrypted with that key.

Lifecycle actions on the key take place in the customer's KMS. The customer rotates the key there and revokes it there. The KMS can also log key operations. For what revoking a key covers, Anthropic directs readers to the CMEK docs.

In terms of products, CMEK covers two surfaces, the Claude API and the Claude Console. The changelog entry lists the feature under the API account type.

In summary, the announcement describes a generally available feature for eligible organizations, built on a customer-owned key in AWS KMS or Google Cloud KMS, with rotation and revocation performed in that KMS and coverage of both the Claude API and the Claude Console.